**Where a Claude Code hook reads its JSON and how it answers**

Claude Code describes an event to a hook as JSON, and the payload is the same for two handler types that use different channels. If the data arrives as a POST request body and the answer goes back in the response body, the handler is an HTTP hook. If the data comes in on stdin and the result leaves through an exit code, stdout, and stderr, the handler is a command hook.